The largest page allowance in this private equity investment committee memo format, 2-3 pages, goes to historical performance in revenue, EBITDA, margins and cash flow, along with quality of earnings adjustments, working capital analysis and capital expenditure (capex) requirements. Those topics sit under the heading Financial Analysis in the format defined by the ic-memo skill of Anthropic's anthropics/financial-services GitHub repository.